A reader of a binder design report should see two sets of numbers side by side: those from the screening predictors and those from the held-out predictor, the structure predictor saved for the last pass over the selected designs. Where they disagree, the report has to say so. Section 9 of the Binder Gauntlet guide asks for this, and the step catalogue repeats it under step 6. Both documents sit in the `binder-gauntlet` folder of the anthropics/life-sciences GitHub repository, which covers designing and checking de novo miniprotein binders.